Where does the closing message of a streamed tool run come from in Go? The beta streaming tool runner in the Claude API Go SDK builds each message itself, so the program asks the runner. A job that logs the result first ranges over `runner.AllStreaming(ctx)` until the loop finishes, checking errors in both loops, and afterwards fetches the last message through `runner.LastMessage()`.

```go
for events, err := range runner.AllStreaming(ctx) {
    if err != nil {
        return err
    }
    for _, err := range events {
        if err != nil {
            return err
        }
    }
}
message := runner.LastMessage()
fmt.Println(message)
```